**A weekly report of unanswered questions**

Knowing where an internal agent falls short lets a platform team fill the gaps. Claude Cowork can produce a gap report every Friday at 4pm that lists the questions the `/ask-the-company` skill couldn't confidently answer, grouped by topic, with suggested owners, and write it to a folder. When that folder is on your computer, Claude can reach it only if the machine is on and awake and the Claude desktop app is open. The feature is a scheduled task, set up by asking Claude or through Scheduled in the sidebar.